**One bucket, two kinds of data**

A team with a single bucket can use it for both kinds of data that Enterprise Frontier Safeguards (beta, Claude Platform) sends to customer-owned storage. The encrypted kind stays closed to your team, and its destination is the mandatory **Sealed Safety Data storage** setting. The readable kind, made up of Transcripts and Safety Cases, arrives in the bucket only if you also select it under **Safety Case and Transcript storage**. That second setting is independent of the first and can be filled in during setup or later.